**What is Anthropic's invoice registration number in Japan?**

*Need Anthropic's T-number for our vendor records. Where can I verify it?*

Anthropic's Qualified Billing Business Registration Number is **T7700150134388**. You can check it on the "Qualified Invoice Issuer Publication Site" of Japan's National Tax Agency. The number relates to Anthropic's registration as a qualified invoice issuing business in Japan. That registration allows corporate customers who are subject to consumption tax to claim input tax credits for the 10% Japanese consumption tax (JCT), which Anthropic levies on services provided to Japanese customers from April 1, 2026.